A wholesale florist wants to see, month by month, whether more money will arrive than leave, and she asks how those totals are worked out. The cash-flow-snapshot skill in Anthropic's Small Business plugin builds three windows: 0–30 days, 31–60 days and 61–90 days.

Each window has the same lines. Expected inflows are the accounts receivable due in the window, adjusted for mean payment lag, the average days a customer takes to pay. Expected outflows are the accounts payable due in the window plus fixed costs, such as rent and payroll, that fall within it. Net cash position is inflows minus outflows. Because of the lag adjustment, an invoice from a habitually late customer can move out of the 30-day window into a later one. A confidence band is then applied to each window.